Keeping a logo clear of slide content and at the same size from one slide to the next is expected on any deck filled by the pitch-deck skill. The usual spot for it is the top-right. That skill belongs to the Pitch Agent plugin in Anthropic's anthropics/financial-services repository and fills investment banking PowerPoint templates with data. Its wording on position is: "typically top-right, consistent size across slides, must not overlap content".